The LSEG Financial Analytics Plugin in Anthropic's anthropics/financial-services repository offers eight slash commands:

```
/analyze-bond-rv
/analyze-fx-carry
/research-equity
/analyze-swap-curve
/analyze-option-vol
/review-fi-portfolio
/macro-rates
/analyze-bond-basis
```

Each of these commands is backed by a corresponding skill that provides deep domain knowledge, so the plugin has eight skills alongside its eight commands. The commands run analyses on LSEG financial data and analytics.